In the events of a Claude Managed Agents session, the `workflow_run.*` family is the one tied to dynamic workflows. The asterisk stands for the rest of the event type, so the family covers types that begin with `workflow_run.`. A client watches for these events to follow a workflow run, the background job in which an agent runs many agents in phases. Session events can be received in real time from `GET /v1/sessions/{id}/events/stream`.